**Memo to the sales team: when we may say yes to ZDR**

Prospects ask whether our product, which is built on Claude Platform, comes with zero data retention (ZDR). On the models covered by Anthropic's eligibility check, the answer depends on the individual company. Anthropic's term for our customers is end customers.

**The test has two parts.** The company needs a direct agreement with us. It also has to qualify in one of two ways: by being on Anthropic's eligibility list, or by meeting criteria that Anthropic approved in writing. We can't start serving anyone else with ZDR.

**"Can't we use our own judgment about who qualifies?"** Our own criteria count only if Anthropic has approved them in writing. Without that approval, a platform gets the eligibility list and checks against it.

**"What changes if we do have written approval?"** Engineering applies the approved criteria to each end customer and records three things: the criteria, the date, and the result. Companies that pass are marked with the type `policy`. A company that doesn't pass still gets checked against the list, so wait for both results before giving an answer.

**"A prospect is on the list but would reach us through another company."** Being listed isn't enough. Without a direct agreement between that company and us, it isn't eligible.

**"Another vendor tells its customers to apply to Anthropic."** Anthropic tells some platforms that their end customers apply to it directly. They follow a different process, "Let end customers apply for zero data retention". It would apply to us only if Anthropic told us so.